A practice manager who reviews the team's meeting preps flips to the end of one, looking for a risk appendix. There isn't one, and the stress-test figures are missing too, though volatility is covered.

The layout follows the `/pre-meeting` skill of Claude for Financial Advisors, Anthropic's plugin, whose rule is "Fold, don't append." Analytics results go inside Portfolio Review, never in a trailing section of their own, as three separately labelled pieces:

- **Volatility & risk drivers**
- **Stress test impact**
- **Allocation vs. closest model**

Each can be omitted independently. A read that didn't come back is left out alone without dragging the other two with it, which explains a prep that has volatility but no stress test. Fund-health ideas and risk flags are folded into Talking Points as plain-English points.